# Acceptance test plan for a hand-written Google Cloud worker

**Scope.** This plan verifies a self-hosted sandbox for Claude Managed Agents (beta) on Claude Models on Google Cloud (Anthropic managed). The system under test is our own worker: the process that polls the environment for work and executes the agent's tool calls.

**Setup.**

- A self-hosted environment exists, and its ID has been given to the worker at startup.
- The tester's machine has the `ant` CLI or the SDK, which is still required for reading stats and creating sessions.
- Not part of setup on this platform: generating an environment key, installing `ant` on the worker host, or launching the `ant` worker.

**Test 1: the worker is visible.** Start the worker and read the environment's work stats. In the Python SDK, with a `client` that uses the platform's credentials:

```python
stats = client.beta.environments.work.stats(environment_id)
print(f"workers_polling={stats.workers_polling}")
```

Expected: at least 1. The figure includes only workers that send the `Anthropic-Worker-ID` header, so check that header when the result is 0.

**Test 2: the worker ID is well behaved.** Inspect several consecutive polls. Expected: the `Anthropic-Worker-ID` value is identical on every poll from one worker, and no two workers use the same value.

**Test 3: tools run on our host.** Create a session and send this task:

```text
Write the output of "uname -a" to hello.txt in your working directory.
```

Expected: `hello.txt` appears in our worker's working directory and describes the host's own kernel, which shows that the calls ran there. The paths `/workspace/hello.txt` (Linux) and `~/workspace/hello.txt` (macOS) belong to the `ant` worker setup, so this test checks our worker's directory instead.